Before writing a guard against risky shell commands for his Claude Code plugin, Mateo, a platform engineer, would like a working sample to start from and a way to test what he writes.

The hook-development skill in Anthropic's plugin-dev toolkit ships with both. Alongside its core `SKILL.md` (1,619 words) it includes three example hook scripts: validate-write, validate-bash and load-context. Three reference docs cover patterns, migration and advanced techniques. For checking his work there are three utility scripts: `validate-hook-schema.sh`, `test-hook.sh` and `hook-linter.sh`.

The skill lists trigger phrases, the wordings meant to bring it into play. They include "create a hook", "add a PreToolUse hook", "implement prompt-based hooks" and "block dangerous commands". The last one matches Mateo's goal directly, and he can read the validate-bash example as he writes his own hook.